**I'd love to record how each response ended, how long it ran, and what it used in tokens. Does a Claude Code mod get any of that, even when I hit interrupt halfway?**

Handle `turn.complete`, which fires when a turn ends. A turn is all the work Claude does for one prompt. Interrupted turns fire it too, with `e.isAborted` equal to `true`, and a subagent's turn fires it with `e.agentId` set. The event carries `e.reason` (one of `answer`, `aborted`, `refusal`, or `error`), `e.answer` with Claude's final text, `e.durationMs` with how long the turn took, and `e.usage` with the turn's token totals.

```javascript
on('turn.complete', async ($, e, next) => {
  $.ui.log('Ended with ' + e.reason + ' after ' + e.durationMs + ' ms')
  return next(e)
})
```